**Q: Claude says my connector's job was cancelled because it asked me a question. I never got to answer anything. Can I reply now?**

Not in that place. The job was an MCP task, a long-running tool call that runs on an MCP (Model Context Protocol) server, and such tasks can ask you for input partway through. When Claude reports in a Claude Code cloud session or a claude.ai chat that the task was cancelled because it asked you a question, you can't answer in that session or chat.

Start the task again from an interactive Claude Code terminal session. Places where you can't answer a task's question include the **Cowork** option, Claude Code's cloud scheduled tasks, and recurring work scheduled from a chat or from Cowork.